Unresolved imports stop a hobbyist's Rust command-line recipe organizer from compiling. He wants Claude to return each recipe as JSON matching a hand-written description of the fields.

That is a structured outputs request on the Claude API with a raw JSON schema, meaning one supplied as plain JSON. In the Claude Rust SDK, `Client` comes from the `anthropic` crate root. The other five names come from `anthropic::types::messages`: `JsonOutputFormat`, `MessageCreateParams`, `MessageParam`, `Model` and `OutputConfig`.

```rust
use anthropic::{
    Client,
    types::messages::{JsonOutputFormat, MessageCreateParams, MessageParam, Model, OutputConfig},
};
use serde_json::{Value, json};
```

Inside an async function returning `anthropic::Result<()>`, he creates the client and sends the request:

```rust
let client = Client::from_env()?;
let response = client.messages().create(params).await?;
```

`params` is built with `MessageCreateParams::builder()` and carries the schema through `.output_config(OutputConfig::new().format(format))`, where `format` is the `JsonOutputFormat`. Both calls can fail, which is why each ends in `?`.